# Which decision is it? Sorting stakeholder questions in a Claude Enterprise rollout

Stakeholders rarely phrase requests in the vocabulary of a rollout plan. A Claude Enterprise rollout has five decisions, made in order (Structure & Identity, Access, Governance, Spend, Visibility), and most questions belong to one of them. The cases below show how to sort them.

*"Can the design group have this connector?"*
This is Access, which settles the surfaces and connectors each group gets. Surfaces are the places members use Claude. The question can be answered only if the design group already exists, since Access depends on groups being in place.

*"Where will the operations team actually use Claude?"*
Access again, this time about surfaces.

*"One of my analysts wants to build a customization and share it. Is that allowed?"*
That belongs to Governance: who can build and share customizations, and how freely. Settle Access first, because the Governance answer depends on what access already reaches.

*"Who owns the escalation on spend?"*
Spend covers it, along with where caps sit. Caps attach to groups and are tuned after usage appears.

*"How will we know whether any of this worked?"*
Visibility answers it. This decision covers what can be measured and how long data is kept, and it is how the outcomes of the earlier four decisions are measured.

When a Governance question arrives while Access is still open, note it and return to it once each group's surfaces and connectors are decided.